Devon maintains a script that mirrors team rosters from his consultancy's Claude organization into a staffing tool. It crashes when told to delete someone who was never on the mirrored roster.

The script reads the Claude Compliance API activity feed, where `group_member_removed` records that one or more members were removed from the group in `group_id`:

```
GET /v1/compliance/activities?activity_types[]=group_member_removed
```

The optional `member_ids` array holds user IDs, or service account IDs (`svac_...`) when a service account was removed. It has one quirk that explains the crash: a requested member that was not in the group is still listed, and it is listed as a user ID. An ID in `member_ids` therefore does not prove that the member belonged to the group beforehand. Devon changes the script to ignore IDs that are absent from his mirrored roster.